Product Tracking Skills is a plugin listed in the Claude plugin marketplace. It provides an AI-powered workflow for product analytics instrumentation, meaning the work of adding event tracking to an application so that usage can be measured. Its listing describes the goal as making SaaS products data-ready, and it names three main activities: scanning the codebase, building a tracking plan and generating code.